Before editing a Claude Code `spawn-runner` hook after a retryable failure, establish whether the hook ran. In a self-hosted environment (public beta, Team and Enterprise plans), find whichever came last for the session ahead of the new request: `stop: handing back session=` or `[runner:orchestrator] nack session=`. The former means a stopping orchestrator skipped the hook, which leaves the hook with nothing to fix. The reported spawn error sits after `reason=` and may span further lines. This is the procedure for requests where `CLAUDE_RUNNER_SPAWN_REASON`, set by orchestrators on v2.1.318 or later, is `hook_failed`.